**Q: How much weight can I put on a protocol generated by the Clinical Trial Protocol skill in anthropics/healthcare? Does it count as regulatory advice?**

It does not. The skill's README says that generated protocols are not medical, legal or regulatory advice. They do not substitute for professional biostatistician review, FDA Pre-Submission meetings or legal review. The README gives its reason in these words: "Clinical trial protocols are complex, high-stakes documents requiring expertise across multiple disciplines." For that reason it calls professional consultation with clinical trial experts, biostatisticians and regulatory affairs specialists essential. The skill, part of the Claude for Healthcare plugin, produces preliminary protocols that carry no official FDA or IRB determination or approval.